# One turn in the life of the next-steps plugin

next-steps, from the anthropics/claude-plugins-community repository, suggests follow-up prompts after each turn. It is a function-hooks plugin, and its hooks are written in `hooks/register.tsx`. It hooks three points: `turn.complete`, `ui.render` and `turn.start`. The sequence below follows them through a single cycle.

**1. The answer finishes.** On `turn.complete`, the plugin calls `$.model.fork`, which forks the session, and asks the fork for likely next prompts. The fork shares the session's prompt cache, and for that reason it costs about one short reply. Suggestions are skipped after an answer shorter than the `minAnswerChars` option, whose default is `80`.

**2. The suggestions are drawn.** The `ui.render` hook on `AbovePrompt` draws them as buttons above the input box. The top suggestion is also handed to `$.prompt.suggest`.

**3. The user presses one.** A press calls `$.prompt.fill`, which writes that suggestion into the prompt box as a draft.

**4. The next turn begins.** Once the user has pressed Enter and a new turn starts, the `turn.start` hook hides the suggestions.

| Moment | Hook or call | Result |
| --- | --- | --- |
| Turn ends | `turn.complete`, `$.model.fork` | Likely next prompts are requested |
| Display | `ui.render` on `AbovePrompt` | Buttons appear |
| Top suggestion | `$.prompt.suggest` | Ghost text in the box |
| Press | `$.prompt.fill` | Draft in the box |
| Turn starts | `turn.start` | Suggestions are hidden |